**Classifier refusals and their three fallback options**

Classifier refusals are supported on Claude Models on Google Cloud (Anthropic managed), the Claude API that Anthropic runs and customers reach through a Google Cloud project. Three beta options fall under them: server-side fallback, client-side fallback and fallback credit. Streaming refusals are supported separately, and neither refusal feature has a beta label itself. Enterprise Frontier Safeguards is in beta, along with Enterprise Frontier Safeguards for customer traffic and the Safety Cases API.